An industry analyst covering sales software is preparing a briefing. He knows one vendor moved from slide decks to account research, and he wants to know whether it planned to stop there or connect the two.

The vendor is Tome, and Anthropic's case study records its stated plan. Tome saw an opportunity to close the loop between research, strategy and execution. It envisioned starting with deep research capabilities powered by Claude, then expanding to help sales teams through the entire journey, from identifying opportunities to creating compelling presentations and understanding prospect engagement. This was a vision for the future, so the analyst should describe it as Tome's intention. Ves Stoyanov, Head of AI at Tome, said of the outlook: "We strongly believe that AI isn't a moment, it's the future."